To benchmark Claude, a hotel concierge team replays old conversations through the OpenAI SDK. The model's earlier turns in those transcripts hold ordinary text, calls to booking functions, a few declined requests, and some voice replies.

Those turns have the `assistant` role, and the OpenAI SDK compatibility layer for the Claude API sorts their contents into two groups. Fully supported are string content, `text` parts in a content array, `tool_calls`, and `function_call`, so written replies and booking calls carry over. Ignored are content parts of type `refusal`, the `refusal` field, and the `audio` field. Anything stored only in those places is disregarded in the replay. If the wording of a declined request matters to later turns, the team can copy it into string content or a `text` part.